Hints for a capture-the-flag training site come from `claude-opus-5-5` on the Claude API. Whenever a hint arrives empty, the site's code resends the same prompt to the same model up to five times, and on busy evenings the site runs into its rate limits.

Those empty hints are classifier refusals: a safety classifier declined the request, and the HTTP 200 response has `stop_reason` set to `refusal`. Each refused request counts against rate limits whether or not it is billed, so the loop can spend six requests of capacity on one hint. The same model also usually declines the same request again.

The loop should check `stop_reason` and send a refused request to a different model, which is called fallback. Capacity planning should count refused requests along with answered ones.